**We set spending caps on our Claude Managed Agents sessions. Which events should a cost monitor listen for?**

Four events cover it:

- `session.usage` is a snapshot of the session's cumulative usage and tracked list cost.
- `session.status_idle` arrives when the budget cap pauses the session. Check its `stop_reason`, since idling has other causes too.
- `session.thread_status_idle` comes from the primary thread at that same pause, even in a single-agent session with no subagents.
- `session.updated` carrying `budget: null` tells you that the budget was removed.

Because `session.usage` is cumulative, treat each snapshot as the running total and do not add snapshots together. When you set or display the cap, remember that a budget's amount is in cents, so "500" means $5.